**Q: Could someone show me a full example? I'm new to MCP and want to see what a team's `.mcp.json` for Claude Code looks like when the server needs an API key but the key isn't in the file.**

Here is an entry for a stdio MCP server named `rooms`, started with `uvx` and the MCP Python SDK:

```json
{
  "mcpServers": {
    "rooms": {
      "type": "stdio",
      "command": "uvx",
      "args": ["--from", "mcp[cli]==2.4.0", "mcp", "run", "path/to/server.py"],
      "env": { "ROOMS_API_KEY": "${ROOMS_API_KEY}" }
    }
  }
}
```

`command` and `args` together form the command that Claude Code runs to start the server. The `env` field names the environment variable `ROOMS_API_KEY` and contains no key, so each teammate sets that variable in their shell first. Because `path/to/server.py` is relative, start `claude` in the repository's root folder. From a subfolder, the server fails to connect.